The `call-claude` job below shows the standard layout for using Workload Identity Federation (WIF) from GitHub Actions: grant `id-token: write` and `contents: read`, set the federation variables in `env`, check out with `actions/checkout@v5`, fetch GitHub's OIDC token into the identity token file, then run the Python script that calls the Claude API.

```yaml
name: Call Claude
on: push

permissions:
  id-token: write
  contents: read

jobs:
  call-claude:
    runs-on: ubuntu-latest
    env:
      ANTHROPIC_FEDERATION_RULE_ID: fdrl_...
      ANTHROPIC_ORGANIZATION_ID: 00000000-0000-0000-0000-000000000000
      ANTHROPIC_SERVICE_ACCOUNT_ID: svac_...
      ANTHROPIC_WORKSPACE_ID: wrkspc_...  # required when the rule covers multiple workspaces
      ANTHROPIC_IDENTITY_TOKEN_FILE: /tmp/gha-jwt
    steps:
      - uses: actions/checkout@v5
      - name: Fetch GitHub OIDC token
        run: |
          curl -sS -H "Authorization: Bearer $ACTIONS_ID_TOKEN_REQUEST_TOKEN" \
            "$ACTIONS_ID_TOKEN_REQUEST_URL&audience=https://api.anthropic.com" \
            | jq -r .value > "$ANTHROPIC_IDENTITY_TOKEN_FILE"
      - name: Run your script
        run: |
          pip install anthropic
          python your_script.py
```